**Long refactors that shouldn't wait for clicks**

Sofia operates runners for a mobile team whose long refactoring sessions keep pausing for approval. She wants sessions to begin in a mode where actions are reviewed automatically.

In Claude Code self-hosted environments (public beta on Team and Enterprise plans), she can pin auto mode, in which a classifier model reviews actions before they run. She does so from the wrapper script, which the runner starts in place of Claude Code, or from a `command` hook:

```bash
#!/bin/bash
exec "$CLAUDE_RUNNER_CLAUDE_BIN" "$@" --permission-mode auto
```

The flag follows `"$@"`, the runner's own flags, because Claude Code applies the last `--permission-mode` on the command line. The pin holds until a client such as claude.ai/code sets a mode.

Sofia should pin it only where session containers have default-deny network egress and the rest of the deployment hardening. Routine tool calls, `Bash` network requests included, run with no human in the loop in auto mode and on the default pre-approved tool set.